## Recovering an agent after Claude emits broken tool JSON

Midway through a job, the JSON for one tool call turns out to be impossible to parse. With the Claude API's Python SDK and its streaming beta tool runner, the function behind that tool is left untouched. The failure appears in the application's own code, during iteration over the current turn's events. To carry on, the application needs its own running copy of the conversation and a fresh runner started from that copy. What it catches is `ValueError`, with a `try` placed outside the whole loop over `client.beta.messages.tool_runner(..., stream=True)`.

```python
try:
    for stream in client.beta.messages.tool_runner(..., stream=True):
        for event in stream:
            print(event.type)
except ValueError:
    ...  # restart from the mirrored history
```